A hotel chain's booking chatbot answers guests around the clock using a static Claude API key. The team is tired of rotating that secret but cannot take the bot offline to replace it.

Workload Identity Federation replaces the key with short-lived tokens, obtained by exchanging a JWT from the team's own identity provider. The switch needs no downtime:

1. Configure federation in parallel, and confirm that the federation rule (the match conditions for incoming JWTs) matches the workload's token. Leave `ANTHROPIC_API_KEY` in place.
2. Run `ant auth status` inside the workload. The API key still wins, because it ranks above federation in the Anthropic SDK's precedence.
3. Unset `ANTHROPIC_API_KEY` in CI secrets, container environment and shell profiles. Rerun `ant auth status` and confirm that federation now wins.
4. Once the bot runs on the federated token, delete the key on the Claude Console API keys page, `platform.claude.com/keys/api-keys`.